The evaluation rubrics in anthropics/k12-teacher-skills, developed by Learning Commons and Anthropic, have a stated goal: AI-generated instructional materials that are explainable and can be tied to authoritative sources. In the words of the repository's evals README, "every output traces back to validated academic standards, learning science research, and high-quality instructional materials, not an approximation of them."